**Sample feedback to the author of an escalation eval**

The comments below show how an auditor might write up findings on an eval for a support router built on the Claude API. Each case is a customer message labeled "escalate" or "handle", and the label serves as the gold answer, the expected output that the grader compares against. The figures are illustrative.

> **Label distribution.** I counted 170 "handle" labels and 30 "escalate" labels. A router that always picks the more common label would reach 85% accuracy. That number is the majority-class baseline, and I suggest printing it next to the model scores. Because the set has positives and negatives, precision, recall and specificity would tell you more than accuracy by itself.
>
> **Coverage in both directions.** Escalation is covered well, with cases where it should happen and cases where it should not. The sections on refusals and tool use only include cases where the behavior is wanted. Optimizing against one side tends to produce one-sided behavior, so I suggest adding messages where refusing or calling a tool would be a mistake.
>
> **Age of the labels.** Several labels depend on live facts. One case hinges on the price of a plan and another on which library version is supported. Dates and API responses carry the same risk. Do you know when these were last verified? If the key has gone stale, an answer that is correct today will be scored as wrong.

Each comment pairs an observation with a suggestion or a question, since the author may have context that explains the choice.